The Claude for Financial Advisors security policy follows coordinated disclosure, an arrangement in which both Anthropic and the reporter have a part. Anthropic says that it will publish a security advisory on GitHub after a fix is available. Reporters are asked to refrain from public disclosure until one of two things happens: a fix has been released, or 90 days have passed from the initial report. Whichever comes first ends the waiting period.